Customers see a new name or logo on a live Linked billing app before Anthropic has approved it. In the Claude Platform OAuth beta, the edit applies the moment the Claude Console saves it, without waiting for the review to end. Whoever saved the edit is usually the one Anthropic emails with the outcome. In the meantime, the Console displays the app's status as **In review**.